`ANTHROPIC_IDENTITY_TOKEN` holds the OIDC JWT used when the setup component of Claude Platform MCP tunnels (research preview) authenticates through Workload Identity Federation. The one minted at install will have expired by the time you rotate the tunnel token, so mint a new one and export it before running setup. Because federation handles authentication, no API token exists that would need revoking.

```bash
export ANTHROPIC_IDENTITY_TOKEN=...
docker compose run --rm setup
```